Which import does a PHP file need before it can configure SDK-managed retries of refused Claude requests? Two classes are involved, one that retries `->beta->messages` calls and one that is instantiated per conversation, and a grouped `use` statement brings in both:

```php
use Anthropic\Lib\Middleware\{BetaFallbackState, RefusalFallbackMiddleware};

$middleware = new RefusalFallbackMiddleware([['model' => 'claude-opus-4-8']]);
$state = new BetaFallbackState();
```

They serve providers without server-side fallback support, with `MantleClient` and `Foundry\Client` left to a manual retry. The Anthropic PHP SDK keeps both classes in `Anthropic\Lib\Middleware`.